In a stream, the client-side fallback middleware depends on a credit token to continue. This beta SDK middleware retries refused Claude requests on a developer's list of models, but not every refusal comes with a token. When there is none, the stream ends in the refusal even though models on the list have not been tried. The set of refusals affected is not the same everywhere; it differs from one SDK to another.